A refused batch in a workspace with Enterprise Frontier Safeguards (EFS) points to a property of the Claude Platform organization that owns the workspace. EFS workspaces turn away new batches when the organization has Legacy Zero Data Retention, abbreviated Legacy ZDR. Organizations without it face a different consequence: the prompts and responses of their batches are kept by Anthropic somewhere other than the bucket that the organization connected.